A developer in a Claude Enterprise organization selects a model or effort level from the Claude Code picker, and the request is rejected even though the option was listed. This is what happens on an older CLI when the organization's model access settings have disabled that choice: the option remains visible but can't be used. The picker stops showing such options on versions where the settings apply, which means Claude Code CLI 2.1.199 or later.